**Q: One of our agents has web search turned on, and I'd like to see what location it uses to localize results. Where does the Anthropic Terraform provider show that, and what format are the values in?**

The `anthropic_beta_agents` data source gives the approximate user location for search result localization in this block:

```
items.tools.agent_toolset_20260401.configs.web_search.user_location
```

Four read-only String attributes make up the location. `city` holds the city name, and `region` holds the region or state name. `country` is a two-letter ISO 3166-1 country code, written in uppercase. `timezone` is an IANA timezone identifier, for example "America/Los_Angeles". Country and time zone therefore follow standard formats, while city and region are names.